**Q: My Claude request has tool definitions, a system prompt, a document and a long chat history. How many cache points do I get, and where are they allowed?**

One Claude API request holds at most 4 `cache_control` breakpoints. A breakpoint marks the end of a prefix to cache, and any content block can carry it:

- a tool definition
- a system text block
- a message content block of type `text`, `image`, `tool_use`, `tool_result` or `document`

```json
"system": [
  {"type": "text", "text": "<large shared prompt>", "cache_control": {"type": "ephemeral"}}
]
```

You may not need all four. The prompt renders as `tools`, then `system`, then `messages`, so the marker above on the last system block covers the tools and the system prompt together.